An open-source maintainer has let his project's documentation sprawl. Two topics need new pages, the menu no longer follows the order in which people learn the tool, a site setting is out of date, and he wants the fixes to arrive as a pull request, a proposed set of changes. The docs are built with Mintlify.

Each item on his list matches a key capability named in the marketplace listing for the Mintlify plugin for Claude. The plugin's capabilities include creating and editing pages with correct MDX and component syntax, which covers the missing topics. Restructuring navigation covers the menu, and updating site configuration covers the stale setting. The last capability listed is opening pull requests with the changes, so the maintainer can ask Claude to do the work and then put it into a pull request.